**Q: Is `--json` only for `claude plugin install`? And will I always get JSON back?**

It isn't limited to install. In Claude Code, `claude plugin uninstall`, `claude plugin update`, `claude plugin enable` and `claude plugin disable` also accept `--json`. Each prints the same result object that install prints (one JSON object on the last line of stdout with `command`, `outcome` and `message`), along with fields specific to that subcommand.

You won't always get JSON, though. A usage error, such as an invalid `--scope` value, produces no result line at all. The command exits `1` and writes the reason to stderr. Have your script handle a missing JSON line by checking the exit code and reading stderr.